Claude Code gets its own workspace inside a Claude Platform organization. This Claude Code workspace isolates the tool's API keys, usage and rate limits from the organization's other workloads. Nobody sets it up by hand: Anthropic creates it automatically the first time a member of the organization signs in to Claude Code with a Claude Console account.